A developer running Claude Code on Windows who wants a skill available in every project, such as one describing a preferred commit message style, needs the personal skills directory for that platform. The usual path is written `~/.claude/skills`, in the home directory. On Windows, the place to put the skill is `C:/Users/<your-user>/.claude/skills`.